**`allowedMcpServers` and `deniedMcpServers` for self-hosted sessions**

The `allowedMcpServers` and `deniedMcpServers` policy settings filter MCP servers in Claude Code, and they are how you keep a claude.ai connector out of self-hosted sessions. Claude Code applies them to three groups: connectors that Anthropic delivers, servers you seed from the runner host, and servers that users add. As a result, an allowlist deployed for other servers blocks the delivered connectors too. Self-hosted environments, which run cloud sessions on your own runners, are in public beta on Team and Enterprise plans.